**I wrote my Python function and it works fine on its own. How does Claude find out it exists and what to pass in?**

Through a JSON Schema that you write for it. Every tool function, meaning a function of yours that runs when Claude needs additional information, needs a schema that describes it to Claude. The schema tells Claude what arguments the function requires, and it helps Claude understand when and how to use the tool.

In the workflow from the Claude with Amazon Bedrock course, the schema is the second step, right after writing the function. You then call Claude with that schema, run the tool when Claude requests it, and provide the results back to Claude.